Review Replies for Etsy, a plugin in the Claude marketplace for Etsy sellers, includes five skills, each covering one task. They are buyer-follow-ups (messages that buyers are due), handle-bad-review (calm answers to negative or unfair reviews), reply-to-reviews (public replies in the seller's voice), review-patterns (summaries of praise and complaints) and use-reviews-in-listing (listing improvements drawn from what buyers say).